**We already run an IT support request form in Jotform. Am I right that I can change it from Claude rather than only making new forms there?**

Yes. The Jotform connector for Claude edits existing forms through conversation, and you can update them at any time. You can add fields, remove them, reorder them, and customize the layout and theme. Jotform's marketplace listing gives an example close to your case: "Update my IT Support Request form by adding a priority dropdown and department selector." Another example there opens a job application form and adds a required LinkedIn profile field and an optional portfolio URL.